**Question: Moving our Claude app to Google Vertex AI next quarter. It leans heavily on `file_id` references. Anything to watch for?**

Yes, and it affects your design directly: the Claude Files API is not available on Google Vertex AI. The same is true of Amazon Bedrock, so picking that platform wouldn't solve it.

The `file_id` values in your content blocks come from the Files API, the feature that lets you upload a file once (with `client.files.upload()` in the Python SDK) and reference it across Messages API requests. The feature is out of beta and needs no beta header, but that status doesn't extend it to Vertex AI or Bedrock. Review every code path that uploads a file or references one by ID before you commit to the move.